To connect an AWS source account to the Eon platform, a user deploys the Eon CloudFormation stack, which provisions the IAM role, and registers that role. The Eon plugin in the Claude marketplace has a skill that walks users through this work and also covers viewing the connections that already exist. The skill's name is aws-onboarding.